A cleanup job that removes plugins from a Claude Enterprise organization's library marketplace may find one still listed after calling `DELETE /v1/organizations/plugins/{plugin_id}`. Deletion has a prerequisite: the plugin's skills have to leave claude.ai first, a step that depends on the customer-managed encryption key. With that key unavailable, the Plugins API can leave the plugin undeleted and answer with status `400` and the error code `cmek_key_disabled`.